Following Zoom's developer terms of service is one of four conduct expectations for people who contribute to the Zoom Developer Platform Agent Skills. The other three are giving appropriate credit to sources, keeping the focus on improving the documentation, and being respectful and constructive. Together they form the Code of Conduct in CONTRIBUTING.md of the partner-built Zoom plugin, hosted in anthropics/knowledge-work-plugins on GitHub.